Porting a self-hosted Claude Managed Agents worker (beta) from one SDK language to another means converting the gap between memory syncs, because the units differ. Ten seconds is written as `10` in Python, where the value is in seconds. TypeScript needs `10_000` for that same span, and Go needs `10 * time.Second`. Whichever language you use, the minimum is 5 seconds and the default is 15. The `EnvironmentWorker` option that receives the value is `memory_sync_interval` in Python, `memorySyncIntervalMs` in TypeScript, and `MemorySyncInterval` in Go.